**Brainlabs and Claude: stages of an agency rollout**

Anthropic's customer story about the media agency Brainlabs describes an adoption built in layers, ending with a forecast from CTO Ben Vincent.

1. **The target.** CEO Dan Gilbert wanted Vincent's rule, "If you're doing something more than three times, you should try to automate it," applied across the whole business. The original aim was to have Claude live across the workforce in a week.

2. **Cowork goes live.** The rollout of Claude Cowork took four weeks and reached about 1,000 employees, with workshops for strategists, planners and creative leads.

3. **A skills library forms.** During those four weeks employees authored roughly 400 skills, custom additions that extend Claude's capabilities. They are stored in Notion, which packages each one and pushes it to GitHub for revision while the Notion page remains the source of truth.

4. **Agents respond to changes.** The newest addition was Managed Agents running inside Notion and firing when work changes state. According to the case study, this was showing Brainlabs how automation that is proactive, and not only reactive, works in a functioning agency. The team used its agent on its own projects, including managing the Cowork rollout.

5. **Under evaluation.** The team was also evaluating the Claude Agent SDK for more complex server-side agents to sit alongside the Notion-hosted ones.

6. **The forecast.** Vincent regarded all of this as the foundation rather than the finish line. "I think it's going to go so far beyond where we are now," he said, and he predicted "a bunch of agents hosted in a variety of places," which he expected to expand the team's capabilities for the deep strategic work that grows clients' businesses.